The parent `content` block became the required location for cache control on `tool_result` and `document.source` in a Claude API change dated May 1, 2025. Cache control placed inside `tool_result.content` or `document.source.content` was handled in one of two ways. On the last block, the API detected it and applied it to the parent block automatically, for backward compatibility. On any other block, the request failed with a validation error.